**Q: With the Zoom plugin for Claude, am I right that I shouldn't begin with `build-zoom-meeting-sdk-app`, and that another skill comes first?**

Yes. In the partner-built Zoom plugin (repository anthropics/knowledge-work-plugins), `build-zoom-meeting-sdk-app` describes itself as background reference for embedded Zoom meetings across web, mobile, desktop and Linux bot environments. It says to prefer `build-zoom-meeting-app` or `build-zoom-bot` first, and then route to it for platform detail.

The plugin's README describes `/build-zoom-meeting-app` as building an embedded or managed Zoom meeting flow, and `/build-zoom-bot` as building bots, recorders and real-time meeting processors. Begin with whichever of the two matches your project, then turn to the Meeting SDK reference for the platform specifics.